`sandbox_egress_restricted` is an error code that the Claude API's beta Update Federation Rule endpoint, `POST /v1/organizations/federation_rules/{federation_rule_id}`, can return. It comes with HTTP status 403 and appears in the response body as the value of `error.details.error_code`. The endpoint can also return the general HTTP errors that apply to any method of the API.